**Which 403s can Remove User return?**

*Mapping errors for member removal in the Claude API. What codes come with status 403?*

Two codes specific to the endpoint use that status. A request to the beta Remove User endpoint (`DELETE /v1/organizations/users/{user_id}`), which removes a member from the organization, can fail with HTTP 403 and either of these:

- `api_key_requester_unconfirmed`
- `sandbox_egress_restricted`

The status alone can't distinguish them, so branch on `error.details.error_code` in the response body, which holds the code. Add a default case as well, because the general HTTP errors that any Claude API method may return apply to Remove User too.